"Where do I press the test button?" asks an IT administrator at a chain of bike shops. His team uses an inventory assistant from a software vendor that offers Claude, and he's creating the S3 bucket in the chain's own AWS account.

He doesn't press it. For an Enterprise Frontier Safeguards (EFS) customer-held bucket on Claude Platform that belongs to a customer of a company offering Claude, the company registers the bucket and presses "Test setup".

The administrator's part has a before and an after. Ahead of the Terraform apply, he sends the vendor three things: the AWS account's ID, the bucket's name and the AWS region. He then applies the setup file, passing the `user_profile_id` the vendor has for him unless his copy contains it already. Afterwards he tells the vendor the apply is done. Wherever the file mentions the Console or Anthropic, he turns to the vendor.